# Troubleshooting: the API key list looks too short

**Symptom.** A call to the Claude API's List API Keys endpoint, `GET /v1/organizations/api_keys`, succeeds, but the `data` array holds fewer keys than the organization has.

**Cause 1: you read only one page.** The response carries four top-level fields: `data` (an array of APIKey objects), `first_id` and `last_id` (each a string or null) and the boolean `has_more`. Without a `limit` parameter, a page holds 20 items. If `data` has 20 entries and `has_more` is true, more results are waiting in the direction that you requested.

*Fix.* Raise `limit`, which can be anything from 1 to 1000, and keep following the pages. Pass `last_id`, the final ID in `data`, as the `after_id` query parameter to get the next page. To return to the previous page, pass `first_id`, the opening ID in `data`, as `before_id`. An organization with more than 1000 matching keys needs several requests even at the maximum page size.

**Cause 2: the missing keys are Admin API keys.** The endpoint lists Admin API keys only if you ask for them, so further paging does not reveal them.

*Fix.* Ask through the optional array parameter `key_types[]`, which filters by type of API key. It allows `"legacy_admin"`, `"legacy_workspace"`, `"service_account"` and `"user"`. This request filters for the `legacy_admin` type:

```bash
curl -G https://api.anthropic.com/v1/organizations/api_keys \
    -d 'key_types[]=legacy_admin' \
    -d 'limit=1000' \
    -H 'anthropic-version: 2026-10-21' \
    -H "Authorization: Bearer $ANTHROPIC_API_KEY"
```